**Before settling on a smaller model at higher effort**

A developer about to deploy a Claude Sonnet or Claude Opus model at raised effort has one more configuration worth evaluating. It often scores higher than those models at a competitive cost per task. Watch its tool use during testing, because in this configuration search and retrieval calls happen less frequently and some answers may come from memory. The configuration in question is Claude Fable 5.1 with effort set to `low`.